Tomás tightened permissions in a staging namespace by making the dispatcher's access to sandbox objects read-only. Now he wants to know whether that is enough for finished sessions to be paused and later woken up. His cluster runs `cma-dispatcher` with `-claim-mode sandbox_claim`, the claim path, where the dispatcher creates a SandboxClaim through Kubernetes Agent Sandbox for each CMA session.

Read-only access falls one verb short. On the claim path the namespaced Role needs get, list, watch and patch on `sandboxes` in the `agents.x-k8s.io` API group, and `patch` is the verb that suspends and resumes a sandbox. The group matters: `sandboxes` sit in `agents.x-k8s.io`, while `sandboxclaims` and `sandboxwarmpools` sit in `extensions.agents.x-k8s.io`.

Create and delete on `sandboxes` are not among the claim path's grants. Those two verbs are needed with `-claim-mode direct`, where the dispatcher creates the Sandbox itself.